Keeping a user away from certain files on an SSH host is a job for the SSH user's rights on that host, not for Claude Desktop's download setting. Even with every download blocked, the files remain open to view in Claude Desktop and readable by Claude. Blocking all downloads is what `remoteFileDownloads` set to `none` does in Claude Desktop 5.1231.0 or later, and it shouldn't be treated as a security boundary.